`onFailedToStartQuery(bool bTimeout)` is the callback on `IMeetingAICompanionQueryHelperEvent` that fires when AI Query, the AI Companion feature for questions about meeting content, fails to start in the Zoom Meeting SDK for Windows. Its single argument gives the reason. True means the request timed out, and false means it was declined. The Zoom plugin's example in anthropics/knowledge-work-plugins branches on it:

```cpp
void onFailedToStartQuery(bool bTimeout) override {
    if (bTimeout) {
        // Request timed out
    } else {
        // Request declined
    }
}
```